A math homework helper runs on Claude Opus 4.8, and its builder wants harder reasoning only when a student reaches a proof, with the cached session kept intact. Opus 4.8 accepts ordinary mid-conversation system messages, so she assumes it can take the effort-changing kind as well.

The Claude API gates that form separately. A system message carrying `output_config.effort`, shaped `{"role": "system", "content": [], "output_config": {"effort": ...}}`, changes effort while preserving the prompt cache on these models:

- Claude Fable 5.2 and Fable 5.1
- Claude Mythos 5.2 and Mythos 5.1
- Claude Opus 5.6, Opus 5.5 and Opus 5
- Claude Sonnet 5.6 and Sonnet 5.5
- Claude Haiku 5.5, with thinking on only

Opus 4.8 is missing from that list. She can pin one effort setting per route, or move to a listed model and send the beta header `mid-conversation-output-config-2026-07-01`.